**Q: What does a UI state file have to export in the email agent demo's proposed design?**

In the example use cases of the UI State and Components Specification for the email agent demo in anthropics/claude-agent-sdk-demos (a design spec, so check it against the actual code), every UI state file is TypeScript that exports a constant named `config`. Its type is `UIStateTemplate`, parameterized with the type of your state, and it has four fields: `id`, `name`, `description` and `initialState`. The Package Tracker example looks like this:

```typescript
export const config: UIStateTemplate<PackageTrackerState> = {
  id: "package_tracker",
  name: "Package Tracker",
  description: "Tracks package deliveries",
  initialState: { packages: [] }
};
```

Here `initialState` starts the tracker with an empty array of packages.